`auth: .proxied(headers:)`, paired with `baseURL`, points a `ClaudeLanguageModel` at your own back end. It belongs to Claude for Foundation Models, the beta Swift package for the OS 27 betas that exposes Claude through Apple's Foundation Models framework, and it is meant for production. The relay at `baseURL` supplies the Claude API credential server-side, so no key ships in the app. Everything in `headers` travels with every request, which lets the relay authorize the caller.

```swift
ClaudeLanguageModel(
  name: .sonnet5,
  auth: .proxied(headers: ["X-App-Token": "..."]),
  baseURL: URL(string: "https://api.example.com/claude")!
)
```

Supply `[:]` when the relay needs no headers.